# Handover note: releasing Claude Tag resources from our Terraform repository

Our team no longer owns the support channel, but Claude Tag must keep working there. This note covers the `support` channel resource and the Bundle target that attaches a Bundle to it, both managed with Anthropic's Terraform provider. The Claude Tag API is in beta and serves Claude Enterprise organizations only.

**Do not just delete the blocks.** A deleted block means a destroy. For `anthropic_beta_claude_tag_bundle_target`, the Bundle gets detached from the channel. For `anthropic_beta_claude_tag_slack_channel`, the channel would be removed along with its sessions and memory. We imported this channel and never set `deletion_protection`, yet it is on by default even for imports, so that plan would fail.

**Release them instead.** Either method keeps the channel and the attachment:

1. Add a `removed` block for each resource.
2. Or drop them from state first, then delete the blocks:

```sh
terraform state rm anthropic_beta_claude_tag_slack_channel.support
terraform state rm anthropic_beta_claude_tag_bundle_target.support
```

Leave `deletion_protection` as it is. It stops neither a `removed` block nor `terraform state rm`.

**The same technique handles a stuck removal.** If we later try to remove a channel and the API answers `400` with no error code, some setting on that channel prevents removal through the API. Turning Claude off won't get past it. Stop managing the channel as above, then ask an organization owner to do the removal in claude.ai.